**Breaking down Claude Agent SDK cost by model**

To see cost separated by model in the Claude Agent SDK, read the result message that ends the agent loop, not the assistant messages, which carry per-step token counts. The name of the field follows each language's casing style.

```python
# Python: result is a ResultMessage
per_model = result.model_usage
```

```typescript
// TypeScript: result is an SDKResultMessage
const perModel = result.modelUsage;
```

Python code therefore looks for `model_usage`, and TypeScript code looks for `modelUsage`.